The project-artifact skill (anthropics/claude-plugins-official) has an optional step for heavyweight projects, such as a migration with strict invariants. The status page may rename "Success criteria" to "Requirements", split must-haves from nice-to-haves, and attach a falsifiable check to each one. A check can be static, like "this diff is empty", or dynamic, like "run X with the flag on, observe Y stays flat". The step is not mandatory.